**Which model each Nakama agent ran on**

The Nakama is the set of sales agents that Shahboz Ibragimov of Anthropic's Japan team built on Claude Managed Agents. His post of October 16, 2026 named the models as Sonnet, the smaller one, and Opus, the larger one, and assigned them as follows.

| Agent | Job | Model | His reason |
|---|---|---|---|
| Furiwake | Routes inbound leads | Sonnet | Follows a written rulebook |
| Shoudan | Updates Salesforce | Sonnet | Follows a written rulebook |
| Sabaki | Triages his leads | Opus | Needs more judgment |
| Nokori | Summarizes meetings | Opus | Needs more judgment |
| Coordinator | Edits other agents' instructions | Opus | One bad edit would reach every agent |
| Henji | Drafts email replies | Sonnet, with Opus as advisor | Needs judgment but runs most often |

Of the Opus agents, Ibragimov said the coordinator needs the larger model most. Henji was the hard case. Every customer's email is different, so it calls for as much judgment as Sabaki, yet it runs more often than any other agent, all through the working day. Putting it on Opus for every run would have been the most expensive option.

His answer was the advisor strategy in Managed Agents. Henji ran on Sonnet and asked Opus for advice when it reached a decision it could not make on its own. The advisor reads what Henji has done so far and returns one of three things: a plan, a correction or a stop signal. Henji then finishes the draft for Ibragimov's review.

Effort level, meaning how long the model thinks before it answers, is a different setting. He chooses it for each agent separately from the model and raises it only where the reasoning is hard, as with Henji's replies.